**The `environment` key and forward proxies in the MCP tunnel Compose file**

`environment` is the key in `docker-compose.yaml` where a Claude Enterprise MCP tunnel deployment records its forward proxy's address, a step needed only on networks that have a forward proxy. `tunnel-client` already has the key, so the new line joins the existing one:

```yaml
    environment:
      TUNNEL_ID: ${TUNNEL_ID:?}
      HTTPS_PROXY: http://proxy.example.corp:3128
```

The `setup` service has no such key in the reference file, so add one with the same `HTTPS_PROXY` line. If you deleted `setup` to use your own server certificate, edit only the client.